Artemis hands a fired detection to Claude-powered investigation agents, according to Anthropic's case study on the cybersecurity startup. The agents formulate hypotheses, query across log sources, correlate signals, and produce reports with severity assessments and clear chains of reasoning. Deep domain expertise for each log type (Okta, AWS CloudTrail, Entra ID, Crowdstrike) is encoded into every investigation, regardless of which analyst is on shift.